A platform engineer, Farah, maintains the self-hosted environment where her company's Claude Code sessions run. Developers report that a custom band above the prompt, visible in their laptop terminals, never appears in sessions in that environment.

The band is drawn by a Claude Code mod, a plugin made of JavaScript or TypeScript event handlers that run inside Claude Code. Seeing what a mod draws in a self-hosted environment requires Claude Code v2.1.326 or later running in that environment. This threshold is higher than the v2.1.287 that mods need in a terminal, and it applies to the copy inside the self-hosted environment, so a current version on a laptop doesn't satisfy it. Farah's fix is to check which version the environment runs and update it to v2.1.326 or later if it is older.